**Python SDK: how do I link my second request to the first so cache diagnostics can compare them?**

Pass `diagnostics` to `client.beta.messages.create` on both calls. The first uses `None` to opt in, and the second uses `r1.id`:

```python
client = anthropic.Anthropic()

SYSTEM = "You review long manuals. <document>...</document>"

r1 = client.beta.messages.create(
    model="claude-opus-5-6",
    max_tokens=1024,
    cache_control={"type": "ephemeral"},
    system=SYSTEM,
    messages=[{"role": "user", "content": "Outline chapter 1."}],
    diagnostics={"previous_message_id": None},
)

r2 = client.beta.messages.create(
    model="claude-opus-5-6",
    max_tokens=1024,
    cache_control={"type": "ephemeral"},
    system=SYSTEM,
    messages=[
        {"role": "user", "content": "Outline chapter 1."},
        {"role": "assistant", "content": r1.content},
        {"role": "user", "content": "Now outline chapter 2."},
    ],
    diagnostics={"previous_message_id": r1.id},
)
```

The second call keeps the same model, system prompt, and `cache_control`, and extends the history with `r1.content` as the assistant turn. The Claude API compares the two requests, and the outcome is available on `r2.diagnostics`.